**Briefing: status and the weather report in oncall-kit**

**What it is.** The weather report in Anthropic's anthropics/oncall-kit is an opt-in routine that keeps a status canvas updated. In the fictional policy file `examples/run1-webshop/ONCALL.md`, a made-up web shop opted in on 2026-07-06, in month two, and the report page is the "Checkout weather" canvas in #checkout-oncall.

**How often it updates.** The example's cadence targets are 10 min with a page-severity incident open, 20 min with any incident open, and 60 min when things are quiet.

**What counts as an incident.** One exists only when a human declares it, by starting a thread with `🔴 INC:`, the format that matches the `incidents` binding in STACK.md. The policy lets Claude suggest that something deserves an incident, but the declaration is never Claude's.

**What counts as open.** Of the kit's four lifecycle states, `active` and `stale` are open while `mitigated` and `resolved` are closed; `templates/ONCALL.md` holds the full rules. In the example, people move every state. The Interview phase fixed the stale nudge at 24h of quiet, with three-leg evidence required, and the handoff zombie list at 72h.

**What status on demand draws on.** It uses the open incident records plus checkout error rate, decline rate against baseline, relay queue age and p95 latency.

**How the mood is set.** There are four tiers: sunny, partly_cloudy, overcast and stormy. The example sets their boundaries by checkout error rate and by decline rate against the 7-day same-hour baseline. Sunny, for instance, is listed at an error rate < 0.5% and a decline rate < 1.3×. The weather skill reads these boundaries from the policy file and never invents them.